# Troubleshooting: Setting Up the Anthropic SDK for Ruby

When a Ruby application cannot get as far as its first Claude API request, work through these setup checks for the Anthropic SDK for Ruby.

### Is the Ruby version new enough?
The SDK needs Ruby 3.2.0 or later. Confirm which Ruby actually runs the application, and upgrade it if it is older than 3.2.0.

### Is the right gem named?
A gem is a packaged Ruby library. On RubyGems, this SDK is published as `anthropic`, so that is the exact name to use as the dependency.

### Is the gem in the Gemfile?
Installation happens through the application's Gemfile, its list of gem dependencies. Look for a line such as:

```ruby
gem "anthropic", "~> 2.25.0"
```

### Is the library loaded?
Compare the top of your script with the SDK's getting-started example, which loads Bundler's setup first and the SDK second:

```ruby
require "bundler/setup"
require "anthropic"
```

### Where does the API key come from?
Code that calls `Anthropic::Client.new` without an `api_key` argument is not missing anything, because the argument defaults to the `ANTHROPIC_API_KEY` environment variable. In that case, check that the variable is set in the environment where the Ruby process runs and that its name is spelled exactly `ANTHROPIC_API_KEY`. Writing `api_key: ENV["ANTHROPIC_API_KEY"]` reads the same variable, so adding that argument does not fix an unset one.